An open-source maintainer tries to continue a cloud task from his personal fork and gets an error showing two repository names. In a different directory, where his remote uses an SSH shortcut, he gets a confirmation question instead.

Both responses come from the repository check in `claude --teleport`, the Claude Code command that pulls a cloud session into a terminal. It has to run from a checkout of the same repository as the session, and a fork doesn't qualify. From a different repository, Claude Code reports an error naming the session's repository and the checkout's.

The question appears when Claude Code can't parse the remote into a hostname, as with an SSH host alias like `git@work:owner/repo.git`. It asks him to confirm, and it accepts the checkout when the remote's owner and repository name match the session's repository.